**How to retrieve a Connector Request with curl (Claude API, Connectors API beta)**

A Connector Request collects what an organization's current members have asked for regarding one connector in the connector directory. These steps fetch it from the Get Connector Request endpoint.

1. **Confirm that your organization is eligible.** The Connectors API is a beta for Claude Enterprise organizations only. Claude Platform (Claude Console) organizations cannot use it, and neither can organizations that have HIPAA readiness enabled.

2. **Choose a credential.** Use an Admin API key that has the `read:connectors` scope or the `read:org_audit` scope. A Compliance Access Key with `read:compliance_org_data` also works, but that scope is accepted only while the Compliance API is enabled. Store the key in `ANTHROPIC_API_KEY`.

3. **Find the connector's directory ID.** The `directory_connector_id` path parameter takes the ID of the connector's directory listing, which starts with `mcpd_`. It matches the `directory_connector.id` value on Connector Requests and on Connector Request Blocks. Put it in `DIRECTORY_CONNECTOR_ID`.

4. **Send the request.**

```bash
curl https://api.anthropic.com/v1/organizations/connector_requests/$DIRECTORY_CONNECTOR_ID \
    -H 'anthropic-version: 2026-10-21' \
    -H 'anthropic-beta: ce-connectors-2026-09-16' \
    -H "Authorization: Bearer $ANTHROPIC_API_KEY"
```

Keep the `anthropic-beta: ce-connectors-2026-09-16` line on every call. Leaving it out produces a `404` that looks exactly like the response for an endpoint that does not exist, so the status code alone does not point to the missing header.